**What does single sign-on buy us on a self-hosted Claude Managed Agents server?** *Twelve engineers and two backend jobs all paste the same key today. It works, so I need a reason to change it.*

That shared credential is the server API key, the only thing the server accepts by default. Single sign-on lets each of those engineers and jobs call the server under a separate identity, using a token issued by your OpenID Connect (OIDC) identity provider. The server then assigns each caller a role based on the groups in the token.

Keep one thing in mind: enabling single sign-on leaves the server API key valid. It stays an administrator credential with the same access as the `admin` role, so anyone who still holds it can see and change everything.